**Handoff into the Month-End Closer template**

The Month-End Closer managed-agent template in Anthropic's anthropics/financial-services repository is on the receiving end of a handoff from another agent. It accepts `handoff_request` events sent by `gl-reconciler`. Those events carry verified breaks, and the Month-End Closer folds the breaks into its close commentary. The template documents this link together with its three-tier isolation, under the heading "Security & handoffs".